Claude Models on Google Cloud (Anthropic managed) has fixed workspace residency settings. Neither workspace geo (where data is stored at rest) nor the workspace's inference geo settings (where inference may run) can be configured. Every workspace allows all inference geos and uses `"global"` as its default, and the Claude Console displays both inference settings as read-only. US-only inference on this platform requires `inference_geo: "us"` on each request, with a Claude 4.6 or later model.